**Turning a Go function into a tool for Claude**

*Q: How do I wrap my own Go function so the Anthropic SDK's tool runner can call it? What signature does it expect?*

Call `toolrunner.NewBetaToolFromJSONSchema` with three arguments: a name, a description and a handler. It returns the tool plus an error. This belongs to the beta tool runner, which automates the tool use loop in the Anthropic Go SDK.

```go
type GetWeatherInput struct {
    City string `json:"city" jsonschema:"required,description=The city name"`
}

weatherTool, err := toolrunner.NewBetaToolFromJSONSchema(
    "get_weather",
    "Get current weather for a city",
    func(ctx context.Context, input GetWeatherInput) (anthropic.BetaToolResultBlockParamContentUnion, error) {
        return anthropic.BetaToolResultBlockParamContentUnion{
            OfText: &anthropic.BetaTextBlockParam{Text: "Sunny in " + input.City},
        }, nil
    },
)
if err != nil {
    log.Fatal(err)
}
```

The handler accepts a `context.Context` and your tagged struct, which also supplies the input schema. It returns an `anthropic.BetaToolResultBlockParamContentUnion` and an error.